Anthropic's guide "The AI investment firm" says that Claude's access at a firm follows existing permissions. When a person signs in to a connector, which links Claude to one of the firm's systems, the connector uses that person's existing permissions. Claude therefore reaches only what that person can reach. Agents are limited as well: each one gets only the access its task needs, and that access is set by team and business unit.